**Q: Does Claude for Manufacturing redo the historical back-fill each run? And what does the trend show with nothing stored?**

A: Back-fill, the storing of records for earlier days found in the first exports, happens once, on the run that creates the dashboard. Each later run writes its own production day, and re-running an earlier day overwrites that day's record by key. With no history at all, the plugin's live-dashboard rules have the trend panel say so in a sentence: "First run: no stored history yet. The trend starts tomorrow." The week-over-week comparison is skipped in that case rather than shown empty.